**I assumed a Claude batch has one `model` setting at the top that covers everything. Where does it go?**

It goes inside each request. In the Message Batches API, every entry in the `requests` array has a `custom_id`, which is your identifier for it, and its own `params` object. The Messages API parameters live in `params`, so `model`, `max_tokens` and `messages` are set per request. One entry in the TypeScript SDK looks like this:

```typescript
{
  custom_id: "request-2",
  params: {
    model: "claude-opus-5-6",
    max_tokens: 16000,
    messages: [{ role: "user", content: "Explain quantum computing basics" }],
  },
}
```

If all your requests share the same settings, repeat them in every `params` object, then pass the array to `client.messages.batches.create({ requests })`.